**Q: Am I right that clean-data-xls is supposed to show me its plan before it touches my data?**

Correct. The third step of the clean-data-xls skill, from the financial-analysis plugin in Anthropic's anthropics/financial-services repository, is called Propose fixes, and it tells Claude to show a summary table before changing anything. The table has four columns:

```
| Column | Issue | Count | Proposed Fix |
|---|---|---|---|
```

These headings cover the spreadsheet column affected, the kind of issue found there, a count and the fix being proposed. The table follows the scoping and detection steps and comes ahead of the final step, in which fixes are applied.